Version-drift guardrails are one of the needs a team may have when it ships a Zoom Meeting SDK feature on several native stacks. Keeping a version matrix, and running upgrade checks for each platform ahead of release, is the fourth of five steps that the partner-built Zoom plugin for Claude lays out in the typical flow of its "Native Meeting SDK Multi-Platform Delivery" use case.